Labeling hard cases so they can become evaluations, running investigations and red-team exercises, and writing threat intelligence reports for customers are tasks that call for human judgment. They are where analysts put their time once automation takes over the job of pushing alerts through queues. Anthropic's case study describes this shift at Doppel, the platform that defends against phishing and other social engineering.